The Claude Console's prompt about your end users can appear at either of two points in Enterprise Frontier Safeguards (EFS) setup on Claude Platform. One is creating a workspace with EFS on. The other is turning on EFS for the workspace. The Console might not ask at all, so note what happened: for an application with no approved user profile, the next step depends on whether the question was asked.